A freelance translator spent three and a half hours on a client's ticket one Sunday morning and wants those hours recorded on it through a script. In Jira Cloud, such a time entry is a worklog. According to the Jira API reference in the jira-api skill of Anthropic's claude-tag-plugins repository, time is logged with `POST /rest/api/3/issue/{keyOrId}/worklog`. The body carries `timeSpent`, a string such as "3h 30m" (or `timeSpentSeconds` instead), a `started` timestamp, and a `comment`. The comment is written in Atlassian Document Format (ADF), a JSON tree.

```json
{"timeSpent": "3h 30m",
 "started": "2025-06-01T10:00:00.000+0000",
 "comment": {"type": "doc", "version": 1, "content": [
   {"type": "paragraph", "content": [
     {"type": "text", "text": "Translated the help pages"}
   ]}
 ]}}
```

A `GET` on the same path lists the worklogs on that issue.